A workspace admin at a retailer notices that a busy channel mixes senior buyers with new interns. He needs to know who can call on Claude there and how to narrow that down.

In Claude Tag, Claude's identity, meaning its set of connections and skills, belongs to the channel. By default, anyone in the channel can tag Claude. The admin has three controls. He can scope the channel's profile to the least-privileged member. On Enterprise plans, role-based access control (RBAC) lets him decide which members can invoke Claude at all, so a channel governs both what the agent can reach and who can ask. He can also disable Claude Tag in specific channels.

For the mixed channel, he could match the profile to the interns' level of access or, on an Enterprise plan, use RBAC to limit Claude to the buyers.